**What keys can I put at the top level of the Claude Code Telegram plugin's access.json?**

The Telegram plugin's `~/.claude/channels/telegram/access.json` has eight top-level keys: `dmPolicy`, `allowFrom`, `groups`, `mentionPatterns`, `ackReaction`, `replyToMode`, `textChunkLimit` and `chunkMode`. The first four decide which messages reach your Claude Code session, and the last four shape how the bot acknowledges messages and delivers replies. A file using all of them looks like this:

```jsonc
{
  "dmPolicy": "pairing",
  "allowFrom": ["412587349"],
  "groups": {
    "-1001654782309": { "requireMention": true, "allowFrom": [] }
  },
  "mentionPatterns": ["^hey claude\\b"],
  "ackReaction": "👀",
  "replyToMode": "first",
  "textChunkLimit": 4096,
  "chunkMode": "newline"
}
```

Five of the keys can be changed with `/telegram:access set <key> <value>`: `ackReaction`, `replyToMode`, `textChunkLimit`, `chunkMode` and `mentionPatterns`.